The user's report is the first record to collect when an IT admin investigates an Office crash or hang that happened during a Claude for M365 session. Claude for M365 works inside the Office app, and the report pins down three things: the time the problem occurred, which Office app was involved, and whether Office closed or stopped responding. Of these, the time matters most, because it is the key to every other record the admin checks afterward, such as Windows events or OpenTelemetry traces.